# Questions and Answers: OAuth Credentials in the `anthropic_beta_vault_credential` Data Source

**What is this data source?**
It is part of the Anthropic Terraform provider, a public beta installed from the source address `anthropics/anthropic`. The data source reads one credential stored in a vault. Sensitive fields are never returned in responses.

**Where do the OAuth details appear?**
They appear under `auth.mcp_oauth`, which has three read-only attributes: `mcp_server_url`, `expires_at` and `refresh`. The first is marked Sensitive and is the URL of the MCP server that the credential authenticates against.

**Is the access token's expiry always available?**
No. `expires_at` gives the expiry in RFC 3339, but it is absent if the expiry isn't known.

**What does `refresh` contain?**
If the credential supports token refresh, `refresh` holds its refresh token configuration. The OAuth client ID used for refreshing is in `client_id`, the scope of the refresh request is in `scope`, and the OAuth resource indicator is in `resource`. The token endpoint URL used to refresh the access token is in `token_endpoint`, which is marked Sensitive. The remaining attribute is `token_endpoint_auth`.

**What is inside `token_endpoint_auth`?**
The attribute `auth.mcp_oauth.refresh.token_endpoint_auth` has three nested attributes, named `client_secret_basic`, `client_secret_post` and `none`. Each of the three has no fields of its own.

**Does a configuration have to set a beta header?**
It does not, because `managed-agents-2026-04-01` is always sent in the `anthropic-beta` header. The data source's one optional argument, `betas`, is a List of String for extra values, which are sent on top of that one and on top of the provider's own `betas`.